So that rules land in the project's `.claude` directory and not the plugin's, Claude is instructed to take the directory where Claude Code was started as its base path. It is to check for `.claude/` there, run `mkdir -p .claude` when none exists, and save every rule with the Write tool at the relative path `.claude/hookify.{name}.local.md`. The hookify plugin's `/hookify` command marks this location requirement as important.